# Code review: a setup script for a Claude Code cloud environment

A teammate updated an Anthropic-hosted Claude Code cloud environment with **Limited** network access after a Go module failed to download. They also proposed installing a prebuilt Python wheel from their ARM laptop. This is their setup script, which runs before Claude starts working:

```bash
go get go.example.com/mylib
go env -w GOPRIVATE=go.example.com
```

**Order.** The `GOPRIVATE` line belongs above anything that downloads modules:

```bash
go env -w GOPRIVATE=go.example.com
go get go.example.com/mylib
```

**Missing half of the fix.** Skipping the Go module proxy takes two changes. `go.example.com` has to be in the environment's **Allowed domains** field as well as in `GOPRIVATE`. Should the module's code sit on another host, that host goes in **Allowed domains** too.

**Override.** This environment already defines `GOPRIVATE` among its environment variables, and that value wins over the script's. Add the host there, with commas between hosts.

**Trust.** Confirm that the team trusts `go.example.com`. Hosts in `GOPRIVATE` get no `sum.golang.org` verification from Go.

**The wheel.** Each Anthropic-hosted session gets a fresh VM running Ubuntu 24.04 on x86_64, with the repository cloned and common toolchains pre-installed, whatever operating system and CPU the developer uses. Choose the wheel's x86_64 Linux build. The same goes for other precompiled dependencies, such as Ruby gems with native extensions. Sessions routed to a self-hosted environment differ: they run on your own runners with the runner image's tools.

**Testing.** Start a new session to run the updated script, and retry the download there.